# Worked example: two billing categories and the store that supplies examples

Consider an insurance ticket classifier built in Python on Claude Haiku 5.5, as in the Claude Cookbook guide "Classification with Claude" of May 19, 2024. Two of its 10 categories deal with billing. Each is defined in XML as a `<category>` element, with the name in `<label>` and a description of matching tickets in `<content>`:

```xml
<category>
<label>Billing Inquiries</label>
<content> Questions about invoices, charges, fees, and premiums Requests for clarification on billing statements Inquiries about payment methods and due dates
</content>
</category>
<category>
<label>Billing Disputes</label>
<content> Complaints about unexpected or incorrect charges Requests for refunds or premium adjustments Inquiries about late fees or collection notices
</content>
</category>
```

One training ticket reads: "I just got my auto policy renewal bill and the cost seems to be more than what I usually pay. Could you explain the reason for the increase?" Its label is Billing Inquiries, although a higher bill also resembles the unexpected charges described under Billing Disputes.

Working from definitions alone, Claude Haiku 5.5 achieved 74% accuracy over 68 test tickets, with precision and recall of only 0.50 on Billing Inquiries. More context is needed for distinctions this fine.

The guide supplies it by retrieving similar labeled tickets through a simple `VectorDB` class, which stores embeddings (vector representations of text) and searches them by similarity. Calling `VectorDB()` with no argument makes the class take its key from the `VOYAGE_API_KEY` environment variable and create a `voyageai.Client`. The instance starts with empty `embeddings` and `metadata` lists and an empty `query_cache`, and `db_path` points to `./data/vector_db.pkl`.